Daniel maintains a game engine and often steps away from his Claude sessions in Claude Desktop's Code tab for an hour or more while long builds run. He would rather his conversations not be condensed into a summary during those breaks.

The behavior he wants to stop is idle compaction. It summarizes conversations of 200K tokens or more that have been idle for about an hour, so that the next message sends the summary instead of the whole conversation if the prompt cache has expired. It runs in the VS Code extension and in Claude Desktop's Code tab.

The Claude changelog gives one setting for turning it off: `idleCompaction`, set to `false` in `settings.json`. Daniel adds it there:

```json
{
  "idleCompaction": false
}
```

With that value in `settings.json`, idle compaction is off.